**Getting an update accepted by renaming or dropping one tool**

Suppose you try to change some other setting on a Claude Managed Agents (beta) agent, leave its tool list out of the request, and the update isn't accepted. Look at the names of the agent's custom tools. If one of them is, for example, `ant__lookup`, send `tools` with that tool renamed to something like `db_lookup`, or with the tool left out. C# and Go call the field `Tools`. The condition applies to any agent with an existing custom tool whose name starts with `ant__`.